**Auto-compact off. `/context` in Claude Code shows "Context exceeds". Now what?**

Free the space yourself, inside the session. If the warning names `/compact`, run it to summarize earlier turns. Otherwise, or if you would rather start over, run `/clear`.

Resending your message won't help. The warning means the conversation has outgrown the model's context window, and with automatic compaction turned off, messages keep failing until you run one of those commands. In an interactive Claude Code session the failure reads `Context limit reached`. In the output of non-interactive `-p` mode, the same failure reads `Prompt is too long`.